Before writing any code, check that you have an AWS account to call from, that your Python version is 3.10 or later, and that the AWS CLI (AWS's terminal tool) is installed. If the CLI is missing, install it first, since signing in depends on it. Those three items are what a Python script needs to get its first answer from Claude in Amazon Bedrock over the bedrock-mantle endpoint.